**Product spec: a status panel for workflow runs (TypeScript SDK)**

*Scope.* The panel tracks sessions in Claude Managed Agents (beta) where an agent uses dynamic workflows: the agent writes a workflow and starts a run made up of phases and threads.

*In scope.* The panel follows each run's progress, shows its result and reports its cost. None of the three requires the workflow text. Open runs are tracked from the session stream:

```typescript
const openRuns = new Set<string>();
const stream = await client.beta.sessions.events.stream(session.id);
for await (const event of stream) {
  if (event.type === "workflow_run.created") {
    openRuns.add(event.workflow_run_id);
  } else if (event.type === "workflow_run.status_ended") {
    openRuns.delete(event.workflow_run_id);
    console.log(`Run ${event.workflow_run_id} ended: ${event.result.type}`);
  }
}
```

*Labels.* Run and phase names and descriptions come from `workflow_run.created`. That event shortens names to 64 characters, so the panel should not present a 64-character name as necessarily complete.

*Out of scope.* A "view workflow" tab was proposed and dropped. No endpoint serves the workflow and no stream carries it. The closest data the API offers is the labels above and what the workflow gave each thread. The text itself is obtained by asking the agent in a paid turn, which stays a manual step that the session's owner approves.

*Review flags.* The panel marks a run as worth a workflow read in three situations:

1. A phase is open and no thread is created.
2. Results differ from one run to the next.
3. The run is the first since the agent's system prompt changed.

A flag only suggests the read; the panel sends nothing to the agent.